**Plain chats bill the customer fine, but the code-running ones fail**

*Odd pattern in our data-analysis app. Ordinary messages billed to a linked customer succeed. The ones using code execution come back 400 with no code. Have I misconfigured the customer?*

The customer's setup probably isn't at fault. In Claude Platform linked billing (beta on the Claude API), a request that bills a customer and also uses billable code execution features is refused with `400 invalid_request_error` and no error code.

Route those requests differently: authenticate as your app's operator service account and have them billed to you. That workaround is unavailable if Anthropic has limited your organization to billing customers, because such an organization can't pay for requests itself; a request that bills no customer gets 403 `linked_billing_required`.